Three retirement dates in 2026 removed Claude 4-generation models from the Claude API and other Anthropic-operated platforms, where calls to them now fail. June 15 ended `claude-opus-4-20250514` and `claude-sonnet-4-20250514`, following their shared April 14 deprecation. August 5 ended `claude-opus-4-1-20250805`, which had been deprecated since June 5. November 30 ended `claude-sonnet-4-5-20250929`, after a September 30 deprecation. Partner-operated platforms such as Amazon Bedrock keep separate schedules.